**My helper function adds `strict` to everything in the tools list, including the browser use toolset and an MCP one. Will that fly on Claude Sonnet 5.6?**

No, change the helper. On Claude Sonnet 5.6, three toolsets don't accept `strict: true`: MCP, computer use and browser use. Skip those entries.

For your remaining tools, be selective too. The flag turns on strict tool use, and it belongs only on tools that need it, such as one you previously forced with `tool_choice` type `tool`. Each strict tool needs `additionalProperties: false` on every object in its schema, and strict tool use supports only a subset of JSON Schema.